**Q: I figure the claude-quickstarts Browser Use Demo tests drive a real browser through Playwright, since that's what the demo itself uses. True?**

They don't, according to the test README. Anthropic's Browser Use Demo does build its browser automation on Playwright, but the tests mock `BrowserTool`, substituting a stand-in for it, to avoid Playwright dependencies.

Two other external dependencies are handled the same way. The `asyncio` event loops are mocked for controlled testing, and environment variables are mocked via `monkeypatch`. Matching fixtures live in `conftest.py`: `mock_browser_tool` supplies the BrowserTool mock, `mock_asyncio_loop` supplies a controlled event loop, and `mock_environment` sets up environment variables.